**Timeline: the life of one customer's installation in a multi-tenant Zoom app**

The Marketplace Publishing & ISV Guide in the partner-built Zoom plugin (anthropics/knowledge-work-plugins) gives example code for each stage of a customer's installation, which is a row in a table named `zoom_installations`.

**Stage 1: installation.** At the OAuth callback, the app exchanges the authorization code for tokens and uses the access token to look up the account info. It then upserts the row, meaning that it inserts a new one or updates the tokens of an existing one:

```sql
INSERT INTO zoom_installations 
(account_id, access_token, refresh_token, token_expires_at)
VALUES ($1, $2, $3, $4)
ON CONFLICT (account_id) 
DO UPDATE SET 
  access_token = $2,
  refresh_token = $3,
  token_expires_at = $4
```

The expiry value is `new Date(Date.now() + tokens.expires_in * 1000)`.

**Stage 2: normal use.** A helper called `getValidToken(accountId)` loads the installation. With no installation it throws "Account not installed". While the token is unexpired, the helper returns the stored access token.

**Stage 3: expiry.** Once `token_expires_at` lies in the past, the helper refreshes:

```javascript
if (new Date(installation.token_expires_at) < new Date()) {
  const newTokens = await refreshTokens(installation.refresh_token);
  // save both new tokens and the new expiry
  return newTokens.access_token;
}
```

The new access token, the new refresh token and the new expiry are all saved before the access token is returned.

**Stage 4: uninstall.** When the customer uninstalls the app, the webhook handler processes the `app_deauthorized` event. It reads `payload.account_id` and runs `DELETE FROM zoom_installations WHERE account_id = $1`. Deleting the customer's other data per compliance requirements is an optional further step. The handler finishes by returning 200.